Ask two questions about tools when preparing Messages API code for Claude Opus 5.6. Can the model give its answer through a tool? If so, make sure the code copes when a response arrives with no text in it. Do requests use both server tools and client tools? If so, go over the tool loop. These are the no-text and tool loop items of the Claude Opus 5.6 migration checklist, and they hold for any starting model, Opus or Sonnet.